**Q: We're only on Lusha's Free plan, so I assume the Claude plugin is off limits until we upgrade and generate an API key. Correct?**

No, neither assumption holds. The Lusha plugin for Claude works with every Lusha plan, and Lusha's marketplace listing names Free explicitly. No API key is involved either, because the connection takes one sign-in. The listing puts it this way: "One sign in, no API key, every Lusha plan including Free." One cost still applies: revealing a contact through the plugin uses Lusha credits, and you see the cost of each reveal before you spend a credit.